Before swapping the model in a Claude Haiku 4.5 integration, check two things in the request. Does it start the assistant's answer for the model? Does it tune sampling? The first habit, assistant prefill, has to go. For the second, non-default values fail, and a request sent with `anthropic-version: 2026-10-21` fails on any sampling parameter value, so the parameters must be removed entirely there. Each of these cases ends in a 400 from Claude Haiku 5.5.